**One Claude API call per answer feels thin for catching errors. If I can afford extra requests, what are my options?**

Two advanced techniques spend additional requests on catching hallucinations, meaning output that is factually wrong or inconsistent with the context you supplied.

Best-of-N verification sends the same prompt to Claude multiple times, and you compare what comes back. Where the outputs are inconsistent with one another, a hallucination may be the cause.

Iterative refinement chains the requests instead. Claude's output becomes the input to a follow-up prompt that asks it to verify or expand on its previous statements, which can catch and correct inconsistencies.

The first technique repeats a prompt, and the second builds on an answer. Both reduce hallucinations without removing them entirely, so critical information still needs validation.